**Elicitation that depends on one process or sticky routing**

A Model Context Protocol (MCP) server that runs as a single process, or that can guarantee sticky routing of requests, is able to pause in the middle of a tool call. It asks the client for more information, holds off until the answer arrives, and then delivers the tool's response over the SSE stream that the call began on. SEP-2322 (Multi Round-Trip Requests, created 2026-02-03) described this as in-line but async elicitation and reported that many MCP SDKs offered it at the time.